`allowPty` is a macOS-only boolean option of Anthropic Sandbox Runtime (srt), false by default, that allows pseudo-terminal (pty) operations. With it enabled, the seatbelt profile, which holds the macOS sandbox rules, carries `(allow pseudo-tty)` together with read, write and `ioctl` on `/dev/ptmx` and `/dev/ttys*`. A command that allocates a pty of its own needs these permissions. The option is not read on Linux or Windows.